**MCPB Manifest Spec**

The MCPB Manifest Spec defines the full schema, with all fields, for the `manifest.json` file of an MCP Bundle (`.mcpb`), the package format that installs a local MCP server in Claude Desktop. It lives in the `modelcontextprotocol/mcpb` repository on GitHub. The same repository holds two companion references: example manifests from real-world implementations in the `examples` directory, and the CLI documentation, which is the command reference for the MCPB CLI.